# Three Slack Tools Compared: How `summarize-channel` Gathers Its Material

The partner-built Slack plugin in the anthropics/knowledge-work-plugins repository on GitHub includes a command named `summarize-channel`, which summarizes recent activity in a Slack channel named by the user. Before writing anything, Claude is instructed to use three tools, each with a separate job and a fixed place in the sequence.

| Order | Tool | Job in the command | Condition or detail |
|---|---|---|---|
| 1 | `slack_search_channels` | It finds the channel ID for the given channel name. | Any leading `#` is removed from the argument before searching. |
| 2 | `slack_read_channel` | It reads the channel's recent messages. | The default limit is 100 messages. |
| 3 | `slack_read_thread` | It reads the contents of a thread. | It is used for any message that has a thread with replies. |

The tools differ in what they work on. `slack_search_channels` starts from a name and yields an ID, which is why it comes first and why Claude cleans the name beforehand by dropping a leading `#`. `slack_read_channel` follows the lookup and works at the level of the whole channel, bringing in recent messages up to its default of 100.

`slack_read_thread` is the only one of the three whose use depends on what the previous step found. Claude calls it for messages whose threads contain replies, and the command states the purpose directly: the thread contents are read "so the summary captures threaded discussions."